**Q: So I click through Zoom's consent screen, the callback returns to my Team Chat demo, and there's no token anywhere. Where do I look?**

Look at two places. For this exact symptom, where the user OAuth callback returns but the token is missing, the Team Chat runbook in the partner-built Zoom plugin from anthropics/knowledge-work-plugins says to focus on `state` validation and the persistence path. In the runbook's in-app flow, the backend includes `state` when it generates the authorize URL, and the callback validates it and exchanges the `code` server-side. The persistence path is the step after that, where the token gets stored wherever the UI expects it, such as a session, a database, or local storage for a demo.